The `model` object supplied in a Claude Managed Agents agent update (`POST /v1/agents/{id}`) replaces the stored one, taking every field except `effort` with it. One consequence concerns `inference_geo`, which pins the geography serving the agent's model requests: a `model` object that lacks it clears the pin. An agent pinned to `"us"` keeps its pin only if the new object repeats it, as here:

```json
{"model": {"id": "claude-opus-5-6", "effort": "high", "inference_geo": "us"}}
```